**Two IDs to read one certificate**

Kwame, a junior developer in his first week with infrastructure code, has been asked to pull the details of a tunnel's CA certificate into a Terraform configuration. He has the certificate's identifier on a sticky note and assumes that it is all he needs.

It is only half. In the Anthropic Terraform provider (public beta), the `anthropic_beta_tunnel_certificate` data source has two required arguments, both of type String. `certificate_id` is the ID of the certificate and has the form `tcrt_...`. `tunnel_id` is the ID of the tunnel and has the form `tnl_...`. The data source describes a CA certificate attached to a tunnel, and Kwame has to name both.

```hcl
data "anthropic_beta_tunnel_certificate" "current" {
  certificate_id = "tcrt_..."
  tunnel_id      = "tnl_..."
}
```

The prefixes help him keep the two apart: the `tcrt_` value belongs in `certificate_id`, and the `tnl_` value belongs in `tunnel_id`.